The executive-briefing skill, part of the research agent in Anthropic's GitHub repository anthropics/claude-agent-sdk-demos, includes a list headed "Activation Triggers". It says the skill activates when the conversation mentions any of nine phrases: "executive summary", "executive briefing", "C-suite", "board presentation", "leadership team", "stakeholder update", "management report", "one-pager" and "key takeaways". The skill itself turns research findings into executive-ready briefings.